**`start.sh` in the Sentry triage quickstart**

`start.sh` is the entry point to the guided setup of the Sentry triage quickstart for Claude Managed Agents in anthropics/claude-quickstarts:

```bash
cd managed-agents/sentry
./start.sh
```

The script installs or updates Sentry's Agent Plugin for Claude Code at project scope, which `.claude/settings.json` records. It then starts Claude with the repository's walkthrough. That guide provisions the resources, creates the schedule, runs it once, downloads the report, and asks whether the schedule should stay active.